An admin who wants to give Claude Tag a plugin (a bundle of skills) without registering a GitHub repository can send it in as an archive. This also works when a repository is too big to sync, since its download can't exceed 512 MiB. The menu label depends on the settings layout. Where **Policy** appears as a separate page in organization settings, the route is **Plugins**, then **Add plugins**, then **Upload a file**. Otherwise, go to **Plugins & skills** in **Organization settings**, where the **Add** button offers **Upload a plugin**.